The throttling code in a patent search tool checks the size of every prompt before sending it to the Claude API. Very long prompts are counted against a separate, hand-maintained budget, because the 1M token context window once had rate limits of its own. A new engineer wonders whether that branch still reflects how the platform counts traffic.

That branch became outdated on March 13, 2026, when Anthropic removed the dedicated 1M rate limits for all supported models. From then on, an account's standard limits applied across every context length.

In practice, a short query and a prompt holding hundreds of patents were governed by the same account limits. The engineer could delete the size check and the second budget, and throttle all requests against the standard account limits. Long prompts were not exempt from limits after the change, since the standard ones covered them too.